**Recovering when a tool-heavy thread gets a null summary**

Q: My agent's message thread has `tools`, and twice now threshold compaction returned `content: null`. I'd add `instructions` to steer the summary, but threads reject that. What can I do?

A: The Claude API gives you three routes for this beta feature:

1. Resend the identical request, reusing `previous_message_id` if it's a continue request. The new summary call can fail again, and requests with `tools` are one such case.
2. Write the summary yourself, provided no async tool call is running.
3. Send the whole conversation without `thread`. That request does accept `instructions`, which suits your goal.

Check `stop_reason` before choosing. When it is `"refusal"`, a resend might be refused again, so favor routes 2 and 3.